Amara leads a team of six engineers. They have a long prompt for reviewing pull requests and another for pushing a build to staging. Both prompts circulate through chat messages, and by now everyone holds a slightly different copy.

Skills in Claude Code fit this situation. A skill packages a repeatable workflow so that a team can share it. Amara can create one skill for the review procedure and a second for the staging deployment, with names such as these:

```
/review-pr
/deploy-staging
```

With the two procedures packaged as Claude Code skills, her engineers share the same workflows instead of hunting for the most recent version of a pasted prompt.